**Is a file checked on attach or on send?**

*My understanding: if an employee attaches a file in Claude and then deletes it without hitting send, our security server never hears about it. Correct?*

Not for covered uploads. File checks, the beta Inference hooks feature for Claude Enterprise, run when the member attaches the file on claude.ai, not when the member sends the message. The file's details go to your AI security server at that earlier moment, along with the content if **Send file content** is on. A member who attaches something and then changes their mind can't count on the server not having received those details. Tell your members about this timing so they know what attaching a file triggers.